While rolling out Claude at a university, a systems administrator opens one lecturer's Microsoft Entra ID profile and finds several address-like values that differ. She needs to know which is used where.

Four Entra attributes matter:

- `userPrincipalName`: the default SCIM `userName` mapping; it may be in employee ID format.
- `mail`: the standard email, commonly used by the OIDC/SAML email claim.
- `proxyAddresses`: commonly used for the Exchange/M365 primary address.
- `otherMails`: alternative contact emails, which may contain aliases or secondary addresses.

Claude matches single sign-on (SSO) logins to provisioned seats by exact email string. If SCIM provisioning reads one of these attributes and SSO sends another with a different value, access is blocked. She should make SCIM's source attribute match what SSO sends, typically `mail`. This concerns Claude Enterprise plans and Console organizations using SCIM provisioning; Team plans have no SCIM.